Usage events in Claude for M365, Anthropic's Office add-ins, are sent to Anthropic's server at `pivot.claude.ai`, which forwards them to Anthropic's event logging service. Each event has a name and properties such as counts, durations, the model, and the Office app with its platform and version. It also has the device identifier and an ID for the task pane session. With a Claude account sign-in, events carry the account and organization IDs as well.